**Error messages for expired or unknown MCP handles**

An error message from an MCP (Model Context Protocol) server about a bad handle should say what to do next. A handle is the ID that the server returned when a tool created a record and that Claude sends back in later calls. The rule covers two cases: the handle has expired, because the server deletes unfinished records after a set time, or the handle matches nothing on the server. In either case, the reply to Claude is an error that includes the next step.